**Is it right to pause on every `wait` call?**

*My async tool loop sleeps whenever Claude's response contains `wait`. A colleague says that's too broad.*

Your colleague is correct. In an async tool loop on the Claude Messages API, two cases call for an immediate answer.

First, if Claude calls only `wait` and no background call is running, answer right away. Second, if a response calls `wait` alongside another tool, such as `run_tests` or `list_packages`, answer all of the calls at once. Holding the wait call, that is, leaving it unanswered, would delay the other tool's first result.

A hold is appropriate only when `wait` is the sole tool called and a call is still running.